Validate Plugin Marketplace Archive is a beta organization endpoint of the Claude API that checks whether an uploaded plugin marketplace would synchronize into claude.ai. The upload is a `.zip` file of the marketplace directory. Running the check does not connect the marketplace and does not store it. The request goes to the `validate_archive` path:

```
POST /v1/organizations/plugin_marketplaces/validate_archive
```